Porting code to Claude in Microsoft Foundry means revisiting any fallback that the server was handling for you. On Foundry that work moves into your own application through the client-side fallback pattern, for Azure-hosted and Anthropic-hosted deployments alike. The piece to replace is server-side fallback, which appears on Foundry's list of unsupported features and is configured with the `fallbacks` parameter.